# Design note: one frontmatter format for Claude Code skills and command files

Claude Code has merged custom commands into skills, and existing files in `.claude/commands/` keep working. The two kinds of file share almost the same configuration format.

**Layout.** A skill's `SKILL.md` begins with YAML frontmatter between `---` markers, and its instructions follow the closing `---` as Markdown. Here a skill sets four fields:

```yaml
---
name: my-skill
description: What this skill does
disable-model-invocation: true
allowed-tools: Read Grep
---

Your skill instructions here...
```

**Naming.** Field names are lowercase words with hyphens between them, as `disable-model-invocation` and `allowed-tools` show. The only exception is `when_to_use`.

**What is required.** No field is mandatory. Just one, `description`, is recommended, since Claude relies on it to know when the skill should be used.

**Command files.** A command file in `.claude/commands/` accepts the same fields as a skill, apart from two: `name` and `paths`. A command-file counterpart of the skill above drops the `name` line and keeps the other three:

```yaml
---
description: What this skill does
disable-model-invocation: true
allowed-tools: Read Grep
---

Your skill instructions here...
```

A team that maintains both kinds of file therefore has one set of field names to learn, plus those two exceptions for command files.